**Our DBA asked whether the cma-server database contains real secrets. Does it?**

With the default settings, yes. A self-hosted Claude Managed Agents server puts the secrets of vault credentials into its own database unless you configure something else.

To change that, add a `secret_store` section to the server's settings file. From then on, the secret of each new vault credential is written to your secret manager, under a name prefix that you set aside for the server, and the database holds just a reference to it.

Pick the values carefully. If you later remove the section or change settings such as `type` or `prefix`, the server can't find the secrets it wrote earlier until you restore the old values.